**Reading an organization's connectors (Anthropic TypeScript SDK, beta)**

To see which connectors an organization has, make a GET request to /v1/organizations/connectors; the Anthropic TypeScript SDK types the result as `BetaConnectorsPageCursor`. To inspect one of them, append its ID, giving /v1/organizations/connectors/{connector_id}, and the result is a `BetaConnector`. The listing is done by `client.beta.organization.connectors.list` and the single lookup by `client.beta.organization.connectors.retrieve`, both of which are beta methods.

```ts
const connectors = await client.beta.organization.connectors.list({ ...params });
const connector = await client.beta.organization.connectors.retrieve(connectorID, { ...params });
```